**The `BODY` awk pattern**

`BODY=$(awk ...)` is the bash pattern that the plugin-settings skill uses to extract the markdown body of a Claude Code plugin's `.local.md` settings file. The body is the content after the second `---` line, the one that closes the YAML frontmatter. In the awk program, each `---` line increments the counter `i` and is skipped, and other lines are printed once `i` is 2 or more. The skill is part of the plugin-dev toolkit in anthropics/claude-plugins-official, and `$FILE` is the settings file's path.

```bash
# Extract body (after second ---)
BODY=$(awk '/^---$/{i++; next} i>=2' "$FILE")
```